# Tool calls and Remote Control as egress paths in Claude Code

An egress path is a route by which session content can leave a machine. For each such route in Claude Code, an administrator has two questions: which managed settings key restricts it, and which OpenTelemetry event records its use.

Several paths run through tool calls, so the `tool_decision` and `tool_result` events cover them. Bash and PowerShell commands are the first. Five sandbox keys restrict them: `sandbox.enabled`, `sandbox.failIfUnavailable`, `sandbox.allowUnsandboxedCommands`, `sandbox.network.allowManagedDomainsOnly` and `sandbox.network.allowedDomains`.

The WebFetch tool appears in the same two events. Its controls are `permissions.deny` and `allowManagedPermissionRulesOnly`. Tools that upload to claude.ai, Artifact being one example, are also recorded by `tool_decision` and `tool_result`, and they are restricted with `permissions.deny` and `enableArtifact`.

MCP servers add a third event. Calls to their tools show up in `tool_decision` and `tool_result`, while `mcp_server_connection` records connects, disconnects and connection failures. The managed controls are three keys, `allowedMcpServers`, `allowManagedMcpServersOnly` and `deniedMcpServers`, plus the `managed-mcp.json` file.

Remote Control breaks the pattern. It can carry session content off a machine, and administrators restrict it with `disableRemoteControl`, but Claude Code has no dedicated OpenTelemetry event for it. A detection rule can query tool events for shell commands, web fetches, uploads and MCP calls, and it has no equivalent event to query for Remote Control.